Error messages and fields outside the schema's sensitive list are two places where a secret can slip past redaction. That matters whenever a colleague asks you for a log to help troubleshoot an apply that uses the Anthropic Terraform provider (`anthropics/anthropic`). Read it through and confirm it holds no secrets before handing it over. The log in question is the provider's debug log, enabled with `TF_LOG_PROVIDER=DEBUG`.